Anthropic can reject the certificate of a Claude Enterprise MCP tunnel proxy when the server certificate has expired, when your own certificate falls short of a requirement, when a route name contains an underscore, or when the certificate authority (CA) isn't active on the tunnel. Frequency identifies the problem: a rejection shows up as `tls handshake failed` on every request, whereas a lone occurrence while reconnecting is normal.